**Q: Our config has `coworkVmDiskSizeGB` at 50. Is that still the right key name, and will dropping it to 20 shrink the disks?**

That is the older name. From Claude Desktop 19.28495.0, the key for third-party (3P) deployments is called `workspaceVmDiskSizeGB`, and those later versions read both names, so your existing entry is still recognized. Versions before 19.28495.0 use `coworkVmDiskSizeGB`. The setting itself dates from 19.9903.0.

It is an integer from 10 to 100 that gives the size, in GB, of each user's disk for Claude's working files in the workspace VM. When it's unset, the size is 10. Going from 50 down to 20 won't reclaim anything on disks that already exist, because lowering the value does not shrink a disk.